**Scheduling the switch to preinstalled programs on SSH hosts**

Pick a moment when the SSH hosts are idle, with no overnight runs in progress either, and warn users ahead of time. That is how an administrator should schedule moving Claude Desktop to or from a preinstalled remote server and Claude Code. The care is needed because a change in either direction interrupts work in SSH remote sessions, and it can take effect with no restart of Claude Desktop. The setting in question is `sshHostProgramsPreinstalled`.